**Q: My team runs Claude Code through the API rather than a subscription. Where's our usage dashboard, and do I have to be an admin? I only have the Developer role.**

The Developer role is enough. API customers who use the Claude Console find Claude Code analytics at platform.claude.com/claude-code, and five roles can open it: Developer, Billing, Admin, Owner, and Primary Owner.

Don't confuse it with claude.ai/analytics/claude-code. That address is the dashboard for Claude for Teams and Claude for Enterprise plans, where Admins and Owners can view the data. The Console dashboard for API customers covers usage metrics, spend tracking, and team insights.